**Incident review: an approval that could not undo a denial in Claude Managed Agents**

*Setup.* In this illustrative case, a cleanup agent ran with the `auto` permission policy on `bash`. Under `auto`, the server evaluates each tool call, and the call has exactly one of three outcomes: it runs, it is denied, or it pauses for approval.

*What happened.* Several `bash` calls ran. Then the agent issued `rm -rf /workspace/reports`, and its `agent.tool_use` event carried `"evaluated_permission": "deny"`. An operator who wanted the directory gone clicked Approve, the client sent a `user.tool_confirmation` event with `"result": "allow"`, and the API returned a 400.

*Why one `bash` call differed from the others.* The evaluation weighs the call's input and the session's content up to that point, so two calls to one tool can end differently. The server evaluated this one as high-risk.

*What the agent saw.* The command did not run. The agent received an error tool result with `is_error: true` and text of the form `Permission to use {tool_name} has been denied.` The session kept running.

*Why the 400.* A confirmation is accepted only for an event whose `evaluated_permission` is `"ask"`. A server denial under `auto` falls outside that rule, and no client can override it.

*Changes.*
- The Approve button now appears only for events marked `"ask"`.
- The task's `user.message` now states that the reports directory should be removed. The server assesses session content instead of obeying it, but text in `user.message` events or in a `user.define_outcome` description, relayed end-user text included, counts as the developer's intent and can lead it to allow a call it would otherwise deny. This is no guarantee, since some calls are evaluated as high-risk regardless.